**Help desk replies: requests from developers about risk detection**

Our platform team administers self-hosted Claude Managed Agents. These saved replies answer tickets about risk detection, the feature that checks agent sessions and flags risky ones. They are addressed to people with the `developer` or `user` role.

**"Please run a check for me."**
You can start one yourself. Running a check is open to `admin`, `developer` and `user` alike.

**"My new agent isn't being reviewed."**
Selecting agents is an `admin` action, as are turning risk detection on or off and turning on automatic pause. Send us the agent's name and we'll add it.

**"I paused this agent last week and resumed it without trouble. Today I can't resume it."**
Who paused it decides who can resume it. Anyone able to update an agent can pause and resume it, with one exception: when the pause came from risk detection or from an administrator, only an administrator can lift it.

**"This flag is a false alarm. Can I clear it?"**
Only an administrator can use **Dismiss session**. We look carefully first, for two reasons. The flag disappears for everyone in the workspace, not just for you, and a dismissal can't be undone. It also isn't a permanent exemption, because a later review can flag the same session again.

**"How much did my check cost?"**
The cost of a check is visible only to the `admin` role, even when you started the check, so we'll look it up. For scale, risk detection spend has a limit of $2,000 USD a day at list prices.